**Detecting a missing message loop in a Zoom Windows Meeting SDK app**

A missing Windows message loop can be spotted with one print statement. The guide in the partner-built Zoom plugin for Claude says: "If you never see "CALLBACK RECEIVED", you need a message loop!" Such a loop processes Windows messages while the app waits, as in this code from the guide:

```cpp
MSG msg;
while (PeekMessage(&msg, NULL, 0, 0, PM_REMOVE)) {
    TranslateMessage(&msg);
    DispatchMessage(&msg);
}
```

The statement that prints `*** CALLBACK RECEIVED ***` belongs on the very first line of the SDK's authentication callback, `onAuthenticationReturn(AuthResult ret)`.